Marguerite codes defensively by habit. Her patch to the Anthropic SDK for TypeScript inspects the shape of each server reply so that failures read more clearly.

`REVIEW.md` in anthropics/anthropic-sdk-typescript marks this as Important. It flags a new runtime check of an API response, including a model's tool input, or a new runtime type check of input the caller's types cover, where the code could go on without it. This holds even in a language that doesn't enforce types. A clearer error for a value that would fail anyway is no reason, nor is being more idiomatic or robust.

Four cases are exempt: a null check on an optional value, a value deciding a security or permission question, a tool runner parsing a model's tool input into the tool's declared type, and reading into a possibly non-object error body where the read would otherwise throw, with fields passed through as-is.